When a Claude Code setting takes effect on your laptop but seems missing from a session running remotely, the cause is often where that session lives. Such a session starts from a newly cloned copy of the repository, inside a cloud environment on a separate machine, and as a result picks up only part of the settings files that local Claude Code uses. Claude Code calls this kind of session a cloud session.